**Identifying a Claude API request**

Each response from the Claude API is labeled with a unique identifier, delivered in the `request-id` header. A typical value looks like `req_018EeWyXxfu5pfWkrYcMdjWG`. When the response is an error, its body repeats the identifier in a field called `request_id`. Quoting this value in a support request about one particular call helps get the issue resolved quickly.

How an application obtains the ID depends on the outcome of the call. After an error response, the SDK's error object carries it. Python and Ruby call it `request_id`, TypeScript `requestID`, C# and Go `RequestID`, Java `requestId()`, PHP `getRequestID()`, and Rust `request_id()`.

After a success, the ID comes from the response. Three SDKs place it on top-level response objects: Python and TypeScript as `_request_id`, and Rust as `request_id()`. C#, Go, Java, and PHP make it available through their raw-response accessors, while Ruby goes through middleware. In Python:

```python
client = anthropic.Anthropic()

message = client.messages.create(
    model="claude-sonnet-5",
    max_tokens=1024,
    messages=[{"role": "user", "content": "Hello, Claude"}],
)
print(f"Request ID: {message._request_id}")
```

Claude Platform on AWS adds a second identifier. There, `x-amzn-requestid` is the primary ID and is indexed in CloudTrail, so it is the one for CloudTrail lookups. The Anthropic `request-id` is secondary and belongs in Anthropic support tickets. The SDK's raw-response accessor reads the AWS value.